**Which Anthropic Go SDK release brought API version 2026-10-21?**

A Go application that needs API version 2026-10-21, or that wants to narrow a list of spend limits with the `workspace_id` filter, depends on the release of anthropic-sdk-go published on that same date. The `usage_tier` scope type for listing spend limits arrived with it. That release was 2.0.0. Teams upgrading from a 1.x version should note that support for the new API version was flagged as a breaking change.